Anthropic's case study of World Wide Technology (WWT) reports two results from using Claude in quoting, the process owned by WWT's sales operations team. First, routine quotes came back to WWT's customers faster and with less room for human error. Second, the sales operations advisors who used to assemble those quotes spent more of their time on complex configurations and on supporting the sellers and customers who depend on them.